A code change requested from Claude in Slack shows up on GitHub as a branch or a pull request. The editing doesn't happen on your local machine. Claude first takes a clone of the GitHub repository, changes the files in that clone, and pushes the result. The place where Claude Tag keeps the clone and does the editing is the session's ephemeral sandbox.